The starting limits of the Claude API's Evaluation tier are lower than the standard limits, and they form part of how Anthropic prevents fraud and abuse. They apply while account history is being established for organizations that start on this tier, which may be new or have limited usage history. The limits increase automatically as the organization builds up usage history.